**Is the Claude text editor tool still experimental? My team may move from AWS to Microsoft Foundry and I don't want to lose it.**

It is a stable feature, and it is stable on both sides of that move. The text editor tool, Anthropic's client-side tool that lets Claude view, create and edit files, is available with stable status on each of these platforms:

- Claude API
- Amazon Bedrock, including `bedrock-runtime`
- Claude Platform on AWS
- Claude Models on Google Cloud, Anthropic managed
- Claude Models on Google Cloud, Google managed
- Microsoft Foundry

Whichever of the AWS options you use today, the tool is offered there and on Microsoft Foundry. On any of these platforms it runs in your environment, where your application performs the file reads and edits that Claude requests.